A Claude Tag admin, on the Enterprise plan, is a member whose custom role sets **Claude Tag Admin** to **Can manage**. Claude Tag admins and Owners are the only Enterprise members who can open `claude.ai/oncall` and run setup for Claude Tag on-call, the feature that puts Claude on call for incident response in Slack. Everyone else is excluded, including members with the built-in **Admin** role and channel managers. They don't see **On-call** in the **Code** sidebar and can't open setup.